The `"enabled"` thinking type switches on extended thinking in a Claude Messages API request, and it travels with a `budget_tokens` number:

```python
thinking={"type": "enabled", "budget_tokens": 4096}
```

Two bounds apply to that number. It cannot go below 1,024, and it has to be smaller than the request's `max_tokens`, which leaves room for the answer after Claude finishes thinking. The setting is deprecated. Claude 4.7 and later models don't support it, and they reject any request that carries it with a 400 error.